The annual report for Estonia's e-Business Register, with XBRL, is one of the tasks that a country pack for the Arfiti ERP covers. A guided build of the books for a full year is another feature of the same pack. Both belong to Arfiti Estonia, which is listed as a plugin in the Claude marketplace on claude.com.